**Starting a Python server so its dependencies stay fixed**

Mireille wrote a Python MCP server that looks up recipes, and she wants it listed in the Claude plugin directory. Her draft starts a package at a PyPI version, which the directory doesn't accept as a pin, because a project's owner can add files to a release after it's published.

If her organization has Verified status, the plugin can run PyPI packages through `uv run` with a committed `uv.lock`, the lockfile that pins each package. She uses this `.mcp.json` entry, keeps the options in exactly this order, and substitutes her own server name and script:

```json
{
  "mcpServers": {
    "my-server": {
      "command": "uv",
      "args": [
        "run",
        "--directory", "${CLAUDE_PLUGIN_ROOT}",
        "--project", "${CLAUDE_PLUGIN_ROOT}",
        "--frozen", "--isolated", "--no-dev", "--no-build", "--no-config", "--no-python-downloads",
        "${CLAUDE_PLUGIN_ROOT}/server.py"
      ]
    }
  }
}
```

`${CLAUDE_PLUGIN_ROOT}` is the variable that Claude Code sets to the plugin's installation directory. A reviewer still checks a plugin that uses `uv run` with `--frozen`.